Token usage stays the same when an agent switches from resending its whole history to sending only new messages through Anthropic's Messages API. The reason is that Claude goes on reading the complete conversation at each turn, however little the request itself contains. What shrinks is the size of each request. This distinction applies to the feature named message threads.